An editor at a trade magazine receives notes from freelancers about their AI use. Some run long and say little, and others are a single line. Kwame wants a quick way to tell which ones actually inform the reader.

These notes are AI diligence statements, meaning acknowledgments of AI's role in a piece of work along with the author's commitment to the output. Strong ones share three characteristics that Kwame can use as a test. They are specific about what AI was used for, they describe the human review process, and they make clear who is accountable for the final product.

A note reading "I used Claude to synthesize my background research, checked each claim against primary sources, and take responsibility for the article" passes all three checks. A note reading "AI was involved" passes none, so Kwame can send it back and ask for those three things.